Most of Tomasz's day passes in a shell window. He is a backend engineer on a logistics team, and his current habit with AI is clumsy: he copies a file into a browser chat, reads the reply, pastes the suggested code back, and repeats. He would rather have an assistant that sits in the same window where he runs his commands.

The product for this is Claude Code, Anthropic's agentic coding tool, which lives in the developer's terminal. Because it runs in the terminal, Tomasz works with Claude in the place he already has open instead of shuttling text between a browser and his project. From there he can use Claude Code to plan a change, write it, debug it, and ship it.